**Briefing for Engineering Leads: The Dragonboat Plugin for Claude**

*Who it serves.* Engineering teams are one of three audiences the Dragonboat plugin names, alongside product and go-to-market teams. All three use it to work with live data and insight, both from Dragonboat and from whatever tools are synced into Dragonboat.

*What it claims for delivery.* The plugin's Claude marketplace listing makes four delivery claims. Coding agents can build with context. Progress can be tracked. The loop on documentation can be closed. Release notes, enablement and launch plans can be automated.

*Retrieval tools.* Five of the plugin's tools begin with `get`:

- `get_custom_fields`
- `get_org_integrations`
- `get_portfolio_item_integrations`
- `get_portfolio_item_pdlc_deliverables`
- `get_system_field_names`

Going by their names, two of these concern integrations and two concern fields. The remaining one concerns a portfolio item's deliverables in the PDLC, the product development lifecycle.

*What must be in place.* The plugin depends on a Dragonboat account on which MCP, the Model Context Protocol, has been enabled. Access goes through an account-specific address of the form `<your-account>.dragonboat.io/mcp`, so a team needs to know its own Dragonboat account name to fill in the placeholder.